Memory stores in Claude Managed Agents (beta) are hosted by Anthropic, version history included. A self-hosted worker interacts with an attached store through a working copy. While it serves the session, the worker keeps that copy under `/mnt/memory/` in your sandbox and syncs changes back to the store. Once it has finished with the session, the worker deletes the copy, unless it exits without running its teardown, in which case the copy remains.